The ip-legal takedown skill in Anthropic's claude-for-legal repository checks `## Matter workspaces` in the practice-level CLAUDE.md. If `Enabled` is `✗`, the in-house default, it skips matter handling. If workspaces are enabled but no matter is active, it asks the user to run `/ip-legal:matter-workspace switch <slug>` or say `practice-level`. Outputs go to the active matter's folder:

```
~/.claude/plugins/config/claude-for-legal/ip-legal/matters/<matter-slug>/takedown/<slug>/
```

At practice level the location is `takedown/<slug>/`. The skill never reads another matter's files unless `Cross-matter context` is `on`.